**Is a server ready for file checks because it returned a test verdict?**

Not necessarily. Whether an AI security server examines uploaded files, and whether it can take in large request bodies, are two questions left open by a successful test in Claude Enterprise Inference hooks. File checks, which are in beta, use file frames, and the test never sends one. All that a returned allow or deny establishes is that the server replied to the **Test connection** request.